A row of Claude API spend becomes a rate only once it is lined up with the right token count, and three facts identify that count: which model, which service tier and which kind of token. In the Usage and Cost Analytics API, the first two come from grouping both `GET /v1/organizations/analytics/cost` and `GET /v1/organizations/analytics/usage` by `model` and `service_tier`. The third comes from an extra grouping on the cost side. That grouping is `token_type`, and its values spell out usage field names, so a cost row labeled `output_tokens` is divided by the usage row's `output_tokens`.